`work.poller()` (TypeScript: `new WorkPoller()`; Go: `environments.NewWorkPoller()`) polls the work queue of a self-hosted Claude Managed Agents environment (beta) and gives you each claimed session, leaving the handling to you, for example launching a sandbox. It is one of three helpers in the Python, TypeScript and Go SDKs. `EnvironmentWorker` suits most cases, since it covers polling, setup and tool runs end to end. `client.beta.sessions.events.tool_runner()` (TypeScript: `client.beta.sessions.events.toolRunner()`; Go: `client.Beta.Sessions.Events.NewToolRunner()`) runs one session's tool calls from a session ID and a tool list, for work you have already claimed.